The preserved-thinking prefix check on the Claude API verifies that the conversation before a replayed `thinking` block is unchanged. It applies to tool definition messages too: these are the `role: "system"` messages that define a tool by value under the `inline-tools-2026-09-15` beta. Once such a message has been sent, rewording it or deleting it counts as an edit to the history like any other. A later change to the tool belongs in a newly appended system message instead.